# Worked example: a new card and a new billing date on Claude Max

Priya pays for Claude Max. Her bank has issued a new card, and she would like the monthly charge to fall on the 1st instead of the 18th.

**Where she subscribed.** Priya bought the plan on the web, so she works in Settings > Billing. Had she subscribed through Claude for iOS or Claude for Android, the Apple App Store or Google Play would handle the payment, and she would manage her payment method and receipts in her app store account.

**Changing the card.** In Settings > Billing she clicks "Update" next to her payment method, types the new card details, and clicks "Update" to save. The new card is now her default payment method. All future renewals go to it, and the previous card is no longer billed.

**Removing the old card.** Priya looks for a button to delete the old card and finds none, because updating the card is what replaces it for billing. The billing page lists only the current default card. The old one may still be stored with Anthropic's payment processor even though it is never charged, so to have it fully removed from her account she contacts the support team.

**Moving the date.** No setting changes the billing date directly. Priya unsubscribes from her current plan and resubscribes on the 1st, which establishes her monthly billing cycle on that date.

The same steps apply to Claude Pro and Claude Ultra subscriptions purchased on the web.